A startup founder notices that his sales deck names two rival companies, his website says only "other tools", and his blog describes the product's market with a different label in each post. He needs to know which choices to pin down. The brand-review skill in Anthropic's marketing plugin (knowledge-work-plugins repository) lists four decisions under competitor and category terms. The brand decides how to refer to its product category, using its own preferred framing. It decides how to refer to competitors, either by name or generically. It identifies terms that competitors have coined and should be avoided, so as not to reinforce their positioning. It also records its preferred differentiation language, the wording that says how the product differs. The skill leaves the choice between naming rivals and describing them generically to the brand.